The name Claude Mythos 5.2 refers to the same model that Anthropic offers as Claude Fable 5.2. Nothing differs in specifications or pricing between the two. The difference lies in who may call it: Mythos 5.2 is open only to organizations that Anthropic has verified through one of its verification programs. The Cyber Verification Program is one example of such a program. To request access, an organization applies to whichever program covers its use case.